**Q: Could someone show me what an MCP server's "unauthorized" response actually looks like when it hints at the needed scope?**

This example follows the Model Context Protocol (MCP) authorization specification, version 2026-07-28, which applies to HTTP-based transports:

```http
HTTP/1.1 401 Unauthorized
WWW-Authenticate: Bearer resource_metadata="https://mcp.example.com/.well-known/oauth-protected-resource",
                         scope="files:read"
```

The `WWW-Authenticate` header uses the `Bearer` scheme and carries two parameters. `resource_metadata` is the URL of the server's Protected Resource Metadata document, which the client fetches to learn which authorization server or servers are associated with the MCP server. `scope` names the scope required for the resource, here `files:read`. Including `scope` is a SHOULD for servers, so clients may also receive 401 responses without it.